# Sorting a Fault in a Zoom Meeting SDK macOS Integration

The Zoom plugin in Anthropic's knowledge-work-plugins GitHub repository (`partner-built/zoom-plugin`) includes a macOS Lifecycle Workflow reference for the Zoom Meeting SDK (software development kit). It names four failure domains, which are categories of fault. The questions below follow its list and help place a problem in one of them.

**Is there a mismatch in the authentication or the signature?** That is the first domain, "Auth/signature mismatch." In the reference's lifecycle, a successful SDK auth callback comes after the SDK is initialized and before the join or start flow is selected.

**Are the parameters for joining or starting mismatched?** The second domain is "Join/start parameter mismatch." Selecting the join or start flow is the lifecycle step directly after auth callback success.

**Is the app in custom UI mode, with delegates or controllers out of order?** The third domain reads "Delegate/controller ordering issues in custom UI mode." The reference attaches this domain to custom UI (user interface) mode specifically. In the lifecycle, meeting controller registration takes place once the join or start flow has been selected.

**Does the fault concern a permission or role for one feature?** The fourth domain is a feature-level permission or role mismatch, and the reference names three features for it: recording, breakout and webinar. In-meeting feature activation shares a lifecycle step with meeting controller registration, so it too follows join/start flow selection.